**`OTEL_LOG_TOOL_NAMES`**

`OTEL_LOG_TOOL_NAMES` was added in Claude Code 2.1.352 (December 17, 2026) to log the names of MCP (Model Context Protocol) items, skills and plugins in OpenTelemetry. The names appear in three kinds of events: tool events, `skill_activated` events and `plugin_loaded` events. Tool inputs are not included in what it logs.